**Q: Claude offered to set up Claude Science in the middle of a chat and I clicked "Not now." Did I lose my chance?**

No. Anyone who selected **Not now** earlier can go to claude.ai/science and set up Claude Science from there.

Setup for Claude Science, the research plugins and interactive viewers in Claude, opens in two ways. One is the web page: visit claude.ai/science and turn on Claude Science. The other is a chat, where Claude may offer to set it up when your question suits it or when you ask for it. Having declined the offer, you should use the web page. Pro, Max, and Ultra users add the plugins on a computer, and on Team and Enterprise plans an Owner has to turn on Claude Science first.